Two furniture-rendering studios have merged. One reaches Claude through AWS, the other through Google Cloud, and the lead engineer asks whether both can watch and halt agent jobs that run on their own machines.

Both can. Worker operations for self-hosted Claude Managed Agents are in beta on three platforms: the Claude API, Claude Platform on AWS, and Claude Models on Google Cloud (Anthropic managed). A worker is the process that claims queued work and handles the session.

The Google Cloud team has one extra job: on that platform you write your own worker, and it calls the Environments Work endpoints. Authentication also changes for both teams. On a cloud platform, other credentials take the place of the organization API key and the environment key, so scripts written around those two keys need adapting. The beta header is `managed-agents-2026-04-01`.